A woman who runs a small skincare shop wants a three-scene promo in which a presenter talks to the camera about her new serum. She has installed the quickdesign plugin from the anthropics/claude-plugins-community repository on GitHub and wonders which video model Claude will pick. The plugin's QuickDesign skill answers this with a fixed default: Seedance 2.0 Reference-to-Video, slug `seedance-2.0-r2v`, listed with category `video_generate`, provider fal or kie, and status primary. The skill makes it the default for any spoken-script video, whether UGC (user-generated-content style), talking avatar, promo, explainer or multi-scene ad, in one segment or several. Claude is told to move off it in only two cases. One is explicit user opt-in, such as the shop owner saying `"use Sora 2"` or `"use Kling"`. The other is R2V no longer being in the registry.